**`builtinToolPolicy` and commands without a review verdict**

`builtinToolPolicy` is the Claude Desktop setting that decides what happens when the inference provider's review of a shell command returns no verdict. It matters for Claude tab sessions in **Manual** mode in Claude Desktop 19.39161.1 or later on Claude Platform on AWS. By default the command runs, though Claude can refuse it if the request's content prevented the review, for example because the request was too long. With `Bash` set to `"ask"`, Claude asks the user first.